An IT engineer at a furniture retailer wants a script that reports how Claude is configured in the company's Slack channels. Before writing any code, she needs to know whether her company can use such an interface at all and how stable it is.

The Claude Tag API is the Claude Platform interface that reads those Slack channel and workspace settings. Eligibility is narrow: it is available to Claude Enterprise organizations only, so her first check is whether the retailer is one. The API is also in beta, and its beta header is:

```
experimental-claude-tag-2026-10-21
```

In the Python SDK, the calls sit under the beta namespace, at `client.beta.organization.claude_tag`. From there her script can retrieve a Slack channel or list where a named set of access, called a Bundle, is attached.